Reading a colleague's meeting prep, a senior partner spots an adjusted gross income number and asks where it came from and whether anyone worked it out by hand. If the document came from the `/pre-meeting` skill in Anthropic's Claude for Financial Advisors plugin, the answer should sit beside the number. The skill instructs Claude to cite each estate and tax figure to the estate platform (for example Wealth.com) and to its tax year, and never to recompute or estimate a figure it wasn't given.

The partner might also ask why the family trust has no similar summary. The skill notes that the look-back report, the platform's summary of a filed tax year, exists for filed tax returns only. There is never one for a trust, a will or any other estate document.